**Q: Can both installs keep Helm defaults? Claude Enterprise MCP tunnel, one default install running, adding a second to change the certificate option.**

No. A default Helm install has two tunnel clients, and all installs together should total at most three (pods and hosts). Two default installs would make four, and above three a client can be refused. Beside one default install, set the second install's `gateway.replicaCount` to `1` in its `values.yaml`:

```yaml
gateway:
  replicaCount: 1
```

Two clients from the first install plus one from the second reach exactly three. The low count can be temporary: as an optional last step, after the first install is removed, you can raise the second install's count to the first install's value and apply the change.